**How nonce Secrets get cleaned up on the direct path**

Cleanup of nonce Secrets cannot be done by `cma-dispatcher` itself, since Anthropic's dispatcher for CMA sandbox pods may only create Secrets. With `-claim-mode direct` it writes a Secret holding a fresh nonce that the sandbox's pod uses to authenticate, and makes the Sandbox the Secret's owner. Removal is left to Kubernetes garbage collection, which follows the Secret's ownerReference to its Sandbox.